Up to 1,000 rows in a page, where there used to be 20, is what a script began to receive after Claude for Government release 2026.12.02.1 if its requests left the page size unspecified. The release raised the default page size of the Analytics API, and that default applies to any request that sends no `limit`.